The ticket at a weather-forecasting firm reads, "Script the move of our modeling team's Slack channels onto the machines reserved for that team." Those machines form a restricted pool, which in Claude Tag means a self-hosted runner pool that only some members may use.

A script is the wrong tool for this step. The Claude Tag API (beta, header `experimental-claude-tag-2026-10-21`, available to Claude Enterprise organizations only) can't move a channel or a workspace onto a restricted pool, and it can't move one off. Either attempt returns `400` with `runner_pool_restricted`.

The developer should hand the channel list to an organization owner, who makes the move in claude.ai. Claude Tag's settings are at **Organization settings > Claude Tag**, and a channel's page calls this setting **Environment**. Afterward, the script can confirm the result, because an API read returns the pool's `ccpool_` ID in `environment_id`.